**`client.skills` and `client.files` in Anthropic SDK 2.x**

`client.skills` and `client.files` are the namespaces for the Skills API and the Files API in the 2.x releases of the Anthropic SDK. The CLAUDE.md of the Skills cookbook in anthropics/claude-cookbooks states that both APIs are generally available (GA) in 2.x. It adds two details about the objects involved: skill objects expose `display_name` and `latest_version_id`, and skill versions are addressed by `id`.